**Why a published page stopped being watched**

On a Friday morning, Beatrix, a product manager, published a planning page as an artifact from Claude Code. She never asked for a watch, but one was armed automatically. The page saw no activity through the afternoon, and by evening the watch had ended.

This follows a change to artifact watching in Claude Code 2.1.283. A watch that was armed automatically now ends after 3.5 hours with no activity. The limit concerns only automatic watches; the change does not cover a watch the user asked for.

Beatrix has two ways to re-arm the watch: she can publish the artifact again, or she can watch the artifact again.